Revocation comes late when you swap a certificate authority (CA) that you supplied, with its key, to a Claude Enterprise MCP tunnel. Start by noting the old fingerprint, then generate the new CA and add it to the tunnel with an Owner's help. Next, issue a server certificate from it, verify that certificate, and restart or reload the proxy. The new `ca.key` then goes into your secrets manager. A tool-call test follows, and once it passes the old CA is revoked. This sequence is the **Replace your own CA** procedure.